**What to send IT when Office keeps hanging**

If Office stops responding often while you use Claude for M365, or a request goes wrong, your IT admin needs two things from you: the time the problem happened and a record of the chat. Both go through your usual support channel. The record is a file that holds your chat with Claude, and you get it from the Claude pane by selecting More options and then Download Transcript.